Developers who want type information and inline documentation while writing Claude API code in Ruby get both from the library itself. Comprehensive types and docstrings come in YARD, RBS, and RBI form with the Anthropic Ruby SDK. For networking, that same SDK pools its connections through the `connection_pool` gem and relies on the standard library's `net/http` to transport HTTP traffic.